"Investigate root cause, document findings, escalate if unresolved" is the instruction for reconciling items that have no immediate explanation. It applies to a variance without an obvious cause, an amount contested between parties, an outstanding item that has aged past its expected clearing time, and an unexplained difference of the same type that returns every period. Together these make up Category 3, Requires Investigation, in the `reconciliation` skill that Anthropic ships in the finance plugin of its anthropics/knowledge-work-plugins repository.